Two taps in Settings normally start an upgrade to the Claude Pro plan in Claude for Android: first "Upgrade," then "Pro." The choice of monthly or annual billing follows. Some users see a "Claude Pro" card instead and take a shorter route from it. For the two-tap route, the "Upgrade" button sits on the card titled "Want more Claude?"